Managed Agents on Claude Platform use files from the Files API in two ways. One is to mount the file in the session's sandbox. The other is to refer to the file's `file_id`, the unique identifier returned at upload, in a `user.message` event. Usage differs by product: the Messages API places the ID in a content block.